Yesterday the neighborhood-newsletter summarizer worked. This morning its developer opened a new terminal window, ran the same command, and the Claude API call had no credentials to use.

He authenticates with an API key rather than the CLI sign-in. After creating the key, he had set it as an environment variable:

```bash
export ANTHROPIC_API_KEY="sk-ant-..."
```

This command sets the key for the current shell session only, so the new window started without it. Running the `export` line again in that window restores access. His code needs no change, because the Claude SDK and the `ant` CLI both read `ANTHROPIC_API_KEY` automatically.

Setting the variable for every new shell, or setting it on Windows, takes different steps, which are described under "API key" on the Claude Platform page for CLI authentication options.